When the version of a skill or plugin that a user saved in Claude Desktop on third-party (3P) fails the check for malicious content, that version becomes unusable. Fixing the skill or plugin and uploading it once more triggers a fresh scan, which gives the corrected version its own result. Skill scanning reports a failed version with the result **Blocked**.